**We'd like to fold Access Transparency log verification into an in-house service instead of running the `axt-verify` binary. Will any Merkle log library do?**

Choose a tlog-tiles library that supports ECDSA note keys. The transparency log (in beta) follows C2SP tlog-tiles, an open specification for serving a log as signed checkpoints plus tiles of hashes and entries.

With that library, implement Anthropic's documented verification checklist in order: validate the verifier keys against the published fingerprints, establish the latest checkpoint, check its origin line, verify its signatures, prove the log is append-only, prove each event's inclusion, re-check events seen before, and save the checkpoint and event records. Your verifier also needs each new leaf version's fields, and the rule for which entries to rebuild, before your log starts writing that version.